**Why a mid-conversation switch spoils the numbers**

If a tester flips the top-level effort value halfway through a Claude API session, the prompt cache is invalidated, and the costs recorded afterward reflect that loss as well as the new level. The fix is to start a fresh session for every level. Together with one fixed model and requests that are byte-identical except for `output_config.effort`, this produces a fair effort sweep.